**Q: Our runbook says `claude purge --all --yes`, but some machines are on Claude Code v2.1.200. Will that command work there?**

No. `claude purge` requires Claude Code v2.1.288 or later. On v2.1.126 through v2.1.287, a range that includes v2.1.200, run `claude project purge --all --yes` in its place. The first command, which stops background sessions, stays the same:

```bash
claude daemon stop --any
claude project purge --all --yes
```

Machines on v2.1.288 or later use `claude purge --all --yes` as the second command. On any version, sign in as the developer, quit Claude Desktop completely, and exit all Claude Code sessions in terminals and editors before running the commands, then repeat in each environment, such as Windows and WSL.